The Anytime Testing Machine, or ATM, is an end-to-end practice assessment system created by the education nonprofit Pratham. It uses Claude, on the Claude Platform, for four jobs: generating questions aligned to the curriculum, digitizing students' handwritten answers, grading those answers against structured rubrics, and delivering personalized feedback. Pratham designed it for the conditions in which the organization actually works.